**Q: Claude API, External Storage beta: how do I see the registered buckets, and in what order do they come back?**

Two beta organization endpoints read External Storage, which is a bucket registered from your organization's own cloud account. List External Storage returns the organization's External Storage with the newest first:

```
GET /v1/organizations/external_storage
```

Get External Storage returns a single External Storage in the organization, identified by the ID in the path:

```
GET /v1/organizations/external_storage/{external_storage_id}
```

Use the list call for the overview, where the most recent registration leads, and the get call when you already know the `external_storage_id` and want only that record.